**Q: Our logs show a 404 and a full replay after most async tool results on Claude API message threads. Keep retrying, or change the design?**

Change the design for those conversations: leave the `thread` field off and send the whole conversation on each request. Message threads (beta header `message-threads-2026-08-12`) exist to keep requests small by sending only new messages, but a thread expires 5 minutes after its last request. If most late results, the ones your slow calls deliver in a later request, arrive after that, each costs a failed continue request followed by a replay of everything. Dropping `thread` skips the failed request, and threads don't change pricing or rate limits anyway. In the Python SDK:

```python
reply = client.beta.messages.create(
    model="claude-opus-5-6", max_tokens=16000,
    system=SYSTEM,
    tools=TOOLS,  # your tool definitions
    messages=history + new_messages,  # full conversation, no thread field
)
```